**Q: I came across a folder called spglobal in Anthropic's financial services repo. What is it, and who is it meant for?**

That folder, `plugins/partner-built/spglobal` in the anthropics/financial-services GitHub repository, holds the S&P Global Plugin. It is one of the repository's partner-built plugins. The plugin packages a set of pre-built skills that bring S&P Global's financial data and analytics into an AI workflow. Its README names the intended users as financial professionals who want AI assistance with research, analysis and document generation, with the results grounded in S&P Global data.